**The prefix check on thinking blocks**

The prefix check is a test that the Claude API applies to thinking blocks sent back in a conversation's history, for example with Claude Fable 5.1. A block passes only while everything before it is unchanged. That prefix has three parts: the system prompt, the tool list, and every earlier message. A change to any of them fails the check for the block. The outcome of a failure varies: it might produce a 400 error, and it might not. Application code should therefore be prepared to identify and handle both cases.